A technical writer at a magazine publisher is drafting an internal guide for colleagues who will manage PubMatic work from Claude. He wants the exact identifiers that people may come across, spelled correctly, so the guide doesn't rely on loose descriptions.

The PubMatic listing in the Claude marketplace, which presents the PubMatic MCP connector, names four tools:

- `deal_management`
- `deal_troubleshooting`
- `publisher_reporting`
- `sites_and_adtags`

He can copy these names into the guide as written, in lowercase with underscores. One condition belongs beside them: available tools depend on the PubMatic account type, and the connector shows only the tools that the authenticated account is entitled to. A colleague should therefore expect the tools shown to follow the account that he or she connects.